"Fix the request and resend" covers most 400 responses from the Compliance API, with two departures flagged in `error.details.error_code`. When a page of a session's transcript is too large to read, the identical request must not be sent again; the code is `transcript_page_read_limit_exceeded`. When the remedy is a newly created key, the code reads `api_key_not_restricted_to_organization`.